The email address on a Compliance API Activity Feed activity, `actor.email_address`, reflects the moment of recording: it is whatever address the person had at that time. That makes it the wrong key for a list of approved Security posture attestation editors. When you build such an allowlist in your security information and event management (SIEM) system, store `user_id` values and match them against `actor.user_id`.